**Decision guide: what stays on a lead-finder list**

The lead-finder skill in Anthropic's Small Business plugin gives Claude rules for deciding which companies belong on a look-alike list and how long that list should be.

*A company fits well, but no contact can be found.* Keep it and mark the contact unknown. A missing name is no reason to drop a good-fit company, because the business owner may already know them.

*A company appears in a directory but has not been checked.* Hold it back until it is verified. Before a row is added, Claude confirms that the company still exists and still matches, checking that the website resolves and the business looks active. Directories go stale and businesses close, and the skill warns that a list with dead companies on it "gets abandoned after the third bounce."

*Hundreds of companies could be scraped.* Deliver 40 to 60. According to the skill, a five-hundred-row scrape gets ignored: the owner has no way to tell which twenty to start with, and working that out takes more effort than the manual process it replaced. Forty researched rows that each have a reason attached get worked.

*The customer profile is genuinely narrow.* Deliver what exists and say so. If there are only 12 companies, the list has 12 rows. Adding poor fits to reach a number destroys the ranking, which the skill calls the entire value of the deliverable.